A language-tutoring app on the Claude API trims long lessons by cutting the history at an arbitrary index, summarizing the front part and keeping the rest. Sometimes the cut lands between two messages of the same role.

On-demand compaction (beta `compact-2026-09-04`, field `"compaction": {"type": "summarize"}`) has the server summarize earlier messages while thinking in the kept turns stays valid. It calls for sending exactly the `messages` of a request that was already sent, for two reasons. The kept turns must directly follow the summarized messages. The first kept message also must not be one that the API would merge into the last summarized message, which means that it cannot have the same role as that message and cannot be a `role: "system"` message.

The tutor's developer replaces the index-based cut with the saved message list of an earlier lesson request and keeps everything appended after it.